Halfway through a chat about garden layouts, Claude suggests a plant-care connector. The person has no account with the plant-care company, whose developer wants registration to happen right there instead of through a separate form.

Sign in with Claude, in beta, supports this. When someone adds a connector from its listing or from a suggestion in a chat, a dialog box in Claude offers **Continue with Claude**. The connector's authorization server, the part that handles its login, then signs the person in with Claude and creates their account. The person lands back in Claude with the connector connected.

One step is easy to miss: the dialog box is off for a listing until the developer asks Anthropic to turn it on. The plant-care developer builds the flow and also makes that request.